**Q: I only started double-checking Claude after a mistake slipped past me and I noticed it way too late. Is that a common story?**

Your experience matches one of Anthropic's findings. "Anthropic Education Report: How people check Claude's work" says that errors caught too late spur people to form new discernment habits. Discernment is one of the four Ds of the AI Fluency framework, next to Delegation, Description, and Diligence.

For the report, 129 Claude Academy participants were asked what discernment looks like when they work with Claude. Two other findings came out of it: checking Claude's work usually means verifying it against something external, and a lack of domain expertise is the biggest barrier. The report is part of Claude Academy's "Collaborating with AI" collection.